# If-then card for operators of the Anthropic Terraform provider

Keep this card for days when a run of the Anthropic Terraform provider doesn't go as expected.

| If you see this | Then do this |
| --- | --- |
| You supplied a new `secret_value_wo` on an `anthropic_beta_vault_credential`, and Terraform didn't notice | Change the companion `_wo_version` argument too. |
| A vault credential isn't matched to an agent's MCP server | Compare `mcp_server_url` with the URL in the agent's `mcp_servers` entry. |
| A configuration needs edits after a minor-version upgrade | Make the edits, and commit the lock file. |
| An API error looks like a provider problem | Copy the request ID and open an issue. |

**The unnoticed secret.** `secret_value_wo` is write-only: Terraform passes it to the API and saves it in neither state nor plans. Terraform can't detect a change to such a value, and the API never hands secrets back, so the new value travels only when the version argument changes.

**The unmatched credential.** URL is the only thing that the API uses to link a credential to an MCP server, so the two URLs have to be the same.

**The upgrade.** Semantic Versioning 2.0.0 is a general convention for this provider, and some backward-incompatible changes can ship in a minor version. Beta status is a second cause: resource types and their arguments can change. A committed lock file means that new releases arrive when you choose.

**The error.** For any error that the API returns, the provider prints four things: the message, the type, the endpoint and the request ID. Problems go to https://github.com/anthropics/terraform-provider-anthropic/issues, with the request ID included.